**Troubleshooting: the MCP proposal you cited is not the one you meant**

*Symptom.* A reference to a Specification Enhancement Proposal (SEP), a numbered proposal for a major change to the Model Context Protocol (MCP), leads a reader to an unexpected document.

*Cause.* Several SEPs have similar numbers or share a topic. All of the following have the status Final (finalized, reference implementation complete).

**1577 or 2577.** One digit separates these two Standards Track proposals. SEP-1577, created 2025-09-30, is "Sampling With Tools". SEP-2577, created 2026-04-14, is "Deprecate Roots, Sampling, and Logging".

**2577 or 2596.** Both titles concern deprecation. SEP-2577 names three features. SEP-2596, "Specification Feature Lifecycle and Deprecation Policy", is a Process proposal created 2026-04-17.

**1686 or 2663.** SEP-1686, "Tasks", is the Standards Track proposal created 2025-10-20. SEP-2663, "Tasks Extension", is the later Extensions Track proposal created 2026-04-27.

**1613 or 2106.** Both are Standards Track and involve JSON Schema 2020-12. SEP-1613 (2025-10-06) establishes it as the default dialect for MCP. SEP-2106 (2026-01-06) has the tool fields `inputSchema` and `outputSchema` conform to it.

**986, 973 or 1319.** Among these Standards Track proposals, SEP-986 (2025-07-16) specifies the format for tool names. SEP-973 (2025-07-15) exposes additional metadata for implementations, resources, tools and prompts. SEP-1319 (2025-08-08) decouples the request payload from the definition of RPC (remote procedure call) methods.

*Fix.* Cite the number and the title together.